# Questions and Answers on Tone and Etiquette in the slack-messaging Skill

**What is the slack-messaging skill, and where is it kept?**
It is a guidance file whose description reads "Guidance for composing well-formatted, effective Slack messages using mrkdwn syntax", where mrkdwn is Slack's own markup syntax. The file is `partner-built/slack/skills/slack-messaging/SKILL.md`, one piece of the partner-built Slack plugin in the anthropics/knowledge-work-plugins repository on GitHub.

**Does it prescribe one tone for every message?**
No single tone is set. The advice is to match the tone to the channel, and the illustration is that `#general` is usually more formal than `#random`.

**How should an announcement be organized?**
It should have a clear structure in three parts. Context comes first, key info follows, and a call to action closes the message.

**When should a thread reply also appear in the channel?**
The `reply_broadcast` option posts a thread reply to the channel as well. The skill reserves it for one situation, which is a reply containing information that everyone needs to see.

**What is the recommended way to acknowledge a message?**
For simple acknowledgments, the skill favors an emoji reaction over a written reply.

**Can Claude add that reaction through the plugin?**
According to the skill, the Slack MCP tools, which are the tools supplied by the Slack MCP server that the plugin configures, can't add reactions. The instruction to Claude is to suggest that the user add the reaction by hand, if that is appropriate.